`Got:` and `Needed one of:` are the two lists in the Compliance API's missing-scope error message. The first shows the scopes that the key holds, and the second shows the scopes that the endpoint accepts. The error type is `permission_error` and the status is 403. Listing chats with a Console Admin API key returns this body:

```json
{
  "error": {
    "type": "permission_error",
    "message": "Missing required scopes. Got: ['api:admin', 'read:compliance_activities'] Needed one of: ['read:compliance_user_data', 'read:org_audit']"
  }
}
```